**A usage report that is gone for good**

Ahead of a budget meeting, finance manager Aiko asks for last quarter's Claude usage analysis. It had been archived, and now her admin cannot find it. He needs to know whether someone erased it or it is only tucked away.

The Compliance API answers this for Smart Reports, the aggregate analyses of an organization's usage over a date range. The activity `claude_insights_report_deleted` means that an archived Smart Report was permanently deleted and its document removed. An organization admin can do this, and so can the delegate who ran the report (a member allowed to run reports on a limited scope).

```http
GET /v1/compliance/activities?activity_types[]=claude_insights_report_deleted
```

The admin should also read the `purge_confirmed` field on the activity. It says whether the report was removed from the organization's report list as well.